The MuleSoft MCP server's monitoring tools, as listed on the MuleSoft plugin page in the Claude marketplace, are `fetch_monitoring_overview`, `fetch_monitoring_instance` and `fetch_monitoring_drill_down`. All three share the prefix `fetch_monitoring_`. The same listing describes a key feature called Monitor, which it says tracks traffic, cost and performance across every service in a consolidated view. MCP stands for Model Context Protocol.